**Q: I assumed tiers get compared low effort against low effort when screening a Claude cost search. By that test the bigger model always looks worse. Correct?**

That isn't the comparison. The cost-plausibility screen sets a tier's low-effort cell against the medium-effort cell of the next tier down.

Failing that bar takes more than one unfavorable number. No projection within the documented error band may bring the low cell in under that medium cell. A bare point estimate cannot establish "can't", because measured projection errors have run about 2× optimistic and 2.8× pessimistic. Even a true fail on price is only half the case: moving the tier out of the model × effort grid also requires that no token-economy evidence suggests it closes the gap for your workload's regime.